Anthropic's Code Modernization Playbook offers a numerical rule of thumb for judging whether an organization is ready to invest in modernizing legacy code. The measure is the share of time a team spends on maintenance activities rather than on developing new features. When that share is more than 40%, the playbook calls it a clear indicator that modernization could dramatically improve productivity. The figure is presented as a general guide within a broader evaluation of whether the investment will deliver sufficient value.